The Claude Code self-hosted runner carries two cautions in version 2.1.345. For resumed sessions on a kept disk with `--push-outcome-on-release`, old copies of files can undo a teammate's work when you commit, so each session should use a new disk. A breaking change also altered what Claude Code passes to git. If you put your own `git` script in git's place and it blocks what it doesn't know, sessions and plugin installs can fail.